**Q: In code review I suggested throwing an exception in the default branch of our `switch` on activity `type`, because strict validation seems safer. This is the handler for the Compliance API Activity Feed. Good idea?**

Make the default branch forward the activity. A handler for the Activity Feed should pass through any `type` it doesn't recognize. Code written without Security posture activities in mind, for instance, has no case for `org_security_control_attestation_updated`, and throwing there would keep those events out of your SIEM.

Field values get the same treatment. A Security posture activity carries fields such as these:

```json
{
  "control": "directory_sync_enabled",
  "action": "attested",
  "status": "accepted_risk"
}
```

If one of them holds a value your code has never seen, keep the value and let the activity continue downstream.